The InfoTrack plugin in the Claude marketplace, which handles Australian legal, property and compliance searches, lists five tools that carry the `asic_mcp__` prefix and concern organisations:

```
asic_mcp__lookup_organisation_name
asic_mcp__lookup_organisation_number
asic_mcp__order_organisation_extract
asic_mcp__order_organisation_relational_extract
asic_mcp__fetch_organisation_extract_order
```

Going by the verb after the prefix, two of them are lookup tools, two are order tools and one is a fetch tool.